**Q: The diagnosis header names one cause for my dropped thinking blocks. So there's only one bug, right?**

Not necessarily. On Claude API models with preserved thinking, such as Claude Fable 5.1, replayed `thinking` blocks must match the conversation that produced them, and several history edits can break that match on the same request. In that case the API reports just the earliest edit. The diagnosis header gives the cause for the first block that failed, and the kind reads `multiple`.

If you see `multiple`, more edits sit behind the reported one. To see them all, run the `prefix_diff.py` script on the request pair where the conversation first breaks. It prints a separate line for every edit.